**Why does the Claude Code webhook channel example install `zod`? I thought only the MCP SDK was needed.**

You're right that `@modelcontextprotocol/sdk` is the only package a channel strictly requires. A channel is an MCP server that pushes events into a Claude Code session. The example project, which uses Bun, installs two packages:

```bash
mkdir webhook-channel && cd webhook-channel
bun add @modelcontextprotocol/sdk zod
```

The second package is there because the permission relay examples import `zod` directly. Permission relay is the opt-in feature that lets a channel with a trusted sender path forward tool approval prompts so you can approve or deny them remotely. Channels are in research preview, and Team and Enterprise organizations must explicitly enable them.